On his first morning with a new laptop, a freelance web developer installs the Asana plugin for Claude Code so that he can handle his clients' task lists while he works. He wonders whether installation alone finishes the job or whether something else has to happen before he can ask about his tasks.

One more step remains. The Asana plugin requires each user to set up an Asana OAuth app of their own. OAuth is the authentication method that the plugin uses with the user's Asana account to reach workspace data. The setup is needed only once, and the order is fixed: install the plugin first, then run this command.

```
/asana-setup
```

With his Asana account connected, he can work with his workspace in plain language, for example with the prompt "Find all my incomplete tasks due this week".